**We got a PROVEN verdict on a module last week, then I touched up its tests. Does the verdict still hold?**

It does not. In Anthropic's Code Modernization plugin, `/code-modernization:modernize-verify` writes `VERIFICATION.md`, which gives each built module a verdict of PROVEN, PARTLY PROVEN or NOT PROVEN and shows whether a person has signed it. The `modernize-status` command treats a built module as **not proven yet** in two cases: when it has no `VERIFICATION.md`, and when that file is older than the module's code or tests. Since you changed the tests after verification, your `VERIFICATION.md` is now older than they are, and the module falls in the second case.